# Reference Briefing: The Moneytree Plugin and Its Tools

**What it is.** Moneytree is a Claude marketplace plugin for looking into one's own financial data. Its tagline reads "Explore your financial data through conversation", and its page is claude.com/marketplace/plugins/moneytree. According to the listing, a user who connects Moneytree to Claude has all of their finances in one place and can explore them by asking.

**The tools.** The plugin provides eight tools, and every name begins with `list-`:

1. `list-accounts`
2. `list-balances`
3. `list-categories`
4. `list-institutions`
5. `list-investments`
6. `list-transactions`
7. `list-unusual-transactions`
8. `list-utilities-insights`

Two of the names refer to transactions: `list-transactions` and `list-unusual-transactions`. The remaining six refer to accounts, balances, categories, institutions, investments and utilities insights.

**What the listing says about investments.** One of the advertised uses appears under the heading "Make the most of your investments", and it has two stages. A user first sees how their portfolio is performing. After that, the user explores how rebalancing, meaning a change in the mix of holdings, could alter their risk and return. The listing frames the second stage as exploration of what could change.

**Points to remember.** Moneytree is added to Claude from the marketplace, it offers eight tools, and its listing presents asking questions in conversation as the way to work with the gathered financial data.